Deletion by you is what ends the life of a stored transcript from an agent's run on Claude Platform; until you delete it, the transcript persists. A developer who has started many runs with one agent should therefore expect those transcripts to remain until removed. The runs are sessions in Claude Managed Agents (beta), which are stateful resources. The feature is not eligible for zero data retention (ZDR), apart from self-hosted Managed Agents under Legacy ZDR.